A support-desk agent updated its note on a customer's preferred contact hours, and the edit succeeded. Shortly afterward the file showed different text, written by an agent in another session, and the first update was gone.

This is how Claude Managed Agents (beta) resolves one kind of conflict in a self-hosted sandbox. The note is a memory in a memory store attached with `access: "read_write"`. The agent's `write` and `edit` tools change only the local file, and the worker process uploads changes when it syncs. When a memory has changed both in the store and in the sandbox since the previous sync, the store's version overwrites the local file at the next sync, and the agent's change is lost. The agent isn't told. To confirm what happened, look in the worker's log, where a warning is the only sign of the loss.